**I skipped a few apps during onboarding for Claude's enterprise search. Am I stuck with what I picked, or can I change it later?**

You can change it. In the enterprise search project (Team and Enterprise plans), click "Connect" in the Instructions section and allow access to the tools and connectors listed in the modal that appears. That enables additional connectors after initial setup.

To switch individual connectors on or off, open the project, click "Search and tools" in the lower left, and enable or disable the ones you want. Those adjustments apply to new conversations in the project, so start a fresh conversation after making them.